**We had to replace the setup-created CA while repairing a Claude Enterprise MCP tunnel's ID. Old fingerprint or new one when cleaning up the wrong tunnel?**

Use the old one. This case arises when an Owner finds your install's certificate authority (CA) fingerprint revoked under **Certificates** on the correct tunnel, and you replace the CA that setup created. Record the old fingerprint at that point. It then stands for your install in step 2, where you compare it with the fingerprints of the wrong tunnel's installs, stopped ones included. It also identifies the CA in step 3, where an Owner revokes it on the wrong tunnel's page unless another install there prints the same fingerprint. Both steps run only if a wrong tunnel is involved.